# Briefing: Quality Control in the applying-brand-guidelines Skill

**Subject.** The anthropics/claude-cookbooks repository on GitHub includes applying-brand-guidelines as a sample custom skill, a package of instructions that Claude can load for a specialized task. It lives at `skills/custom_skills/applying-brand-guidelines/SKILL.md` and keeps the colors, fonts, layouts and messaging of generated documents consistent with a corporate brand. Acme Corporation, an invented company, supplies that brand. This briefing covers how the skill keeps off-brand work out.

**The final checklist.** Before a document is finalized, the skill instructs Claude to confirm six points:

1. The logo sits in the right place at the right size.
2. Every color is an exact match to the brand palette.
3. Fonts stay consistent from start to finish.
4. The text contains no typos or grammatical errors.
5. Data is presented accurately.
6. The tone remains professional.

**The prohibited list.** Under the words "Never use", the skill names five categories:

- Clip art or stock photos that lack approval
- Comic Sans, Papyrus or decorative fonts
- Rainbow colors or gradients
- Animations or transitions, unless they have been specified
- Branding from, or references to, competitors

**The scripts.** Two are listed in the SKILL.md. `validate_brand.py` is the one concerned with review, and its stated job is to check documents for brand compliance. Its companion, `apply_brand.py`, works on the production side by applying brand formatting to documents automatically.

**Scope notes.** The skill says its guidelines apply to all external communications, that internal documents may use simplified formatting, and that special projects may have exceptions if approval is requested.